Seeing `1.0` in the `ver` claim of a decoded Microsoft Entra token is a reason to pause a Claude API federation setup. The claim names and values of a v1.0 token are not those of the v2.0 tokens that Anthropic's Entra setup assumes, so deal with the difference before going further. This can happen when an existing app registration is reused as the Claude API audience. The setting that yields v2.0 tokens for the audience is `requestedAccessTokenVersion` with the value `2`.